The header string `context-management-2025-06-27` does not repeat the name of the Claude API feature that it enables, so the pairing is worth remembering. It begins with "context-management" and ends with a date. When a request in the Anthropic TypeScript SDK carries it in `betas`, as below, the beta feature being enabled is context editing.

```typescript
const client = new Anthropic();
const result = await client.beta.messages.create({
  model: "claude-opus-5-6",
  max_tokens: 1024,
  messages: [{ role: "user", content: "Hello, Claude" }],
  betas: ["context-management-2025-06-27"]
});
```